**Claude's safety features got in the way of something harmless I was doing. Does Anthropic only want to hear about the dangerous stuff, or can I report this too?**

Anthropic wants both kinds of report. It welcomes reports of safety issues so that it can improve the safety and harmlessness of its Claude models, and it also wants to hear when its safety mechanisms cause user experience issues, which is your case. Either type is reported to Anthropic by email. Include enough detail for Anthropic to replicate the issue, so that someone there can reproduce what you ran into.